**Surely clearing old context always lowers cost, so I should enable it even on short agent runs?**

Anthropic's measurement on Claude Sonnet 5 says otherwise. Its short triage job of 20 issues cost $0.42 USD a run with prompt caching and input trimming (image resizing and tool search). Three context-management levers were then added one at a time, and none paid off:

- Context editing, which clears older content from the prompt, made the run 73% more expensive.
- Compaction fired a single time near the end of each run and cost 7% less. Anthropic counts a change under 10% as no change.
- The prune, which rewrites search results over 2,000 characters, rewrote nothing, because no result was that long.

Costs are means of three runs per setting, with thinking at the model's default.